**Whole Google services that Claude can't reach in Claude Tag by default**

Calls to Secret Manager, Cloud KMS, IAM, API Keys, or Google Kubernetes Engine fail outright on a Claude Tag federated Google Cloud identity with default settings. So do calls to Security Token Service, IAM Service Account Credentials, Cloud SQL Admin, AlloyDB, Cloud Build, Cloud Tasks, Cloud Scheduler, Workflows, Dataproc, Cloud Shell, the Google Workspace Admin SDK, and many more. Naming the service in the path instead of the host makes no difference. The cause (current behavior, may change) is the setting **Block requests that mint new credentials**.